**Our wrapper streams Claude's text to the client and drops everything else. Do I have to rebuild it to get a useful eval?**

No rebuild is needed. What the eval runner lacks is three fields that a streaming proxy or wrapper may not surface: `model`, `usage` and `stop_reason`. Without them, the eval report cannot derive cost or flag truncated outputs.

The fix is a small additive change to the wrapper's final event so that it includes those three values. The runner can then record `model`, `usage` and `stop_reason` for each case while still going through the wrapper, which is the app's real entry point. Check for this gap when you first read the entry point's code.